# Worked example: reviewing 847 flagged emails with Claude in Chrome

A user asks Claude in Chrome, Anthropic's browser extension, to scan a Gmail inbox for retailer promotions, newsletters unopened for 3+ months, automated notifications and SaaS marketing. The prompt excludes mail from people, mail with attachments and mail from the company domain, and it asks for a list by sender to review before deleting. The goal is one bulk decision in place of hundreds of individual clicks.

**The report.** Claude returns 847 matches, counted by category and then by sender:

| Category | Emails | Sample senders |
|---|---|---|
| Retailers and brands | 312 | Amazon promotional (89), Target Circle (45) |
| Unopened newsletters | 203 | Morning Brew (67), The Hustle (52) |
| Automated notifications | 198 | LinkedIn notifications (78) |
| SaaS marketing | 134 | Notion tips (23), Figma updates (19) |

It also states what it left alone: all emails from people, 34 emails with attachments, and everything from the company domain. The report ends by asking whether to delete all 847 or keep some of the senders.

**Three possible replies.** The user can make exceptions and confirm:

> Keep Morning Brew and the Figma updates. Delete everything else.

Deleting does not stop a sender from writing again, so the user can ask for unsubscribes instead:

> For the retailers with more than 15 emails, go through and unsubscribe me instead of just deleting.

Claude can also spot receipts and payment confirmations during a scan, so a third request turns the session toward spending:

> While you're in there, can you find any recurring payment emails?

That search shows which subscriptions the user pays for, including ones they forgot to cancel.